**Matching configuration needs to Claude Code features**

Different configuration needs in Claude Code have different homes. Instructions that Claude should actually follow go in a lean CLAUDE.md. A procedure that comes up again and again is packaged as a skill. Each job also calls for its own choice of the right permission mode. These topics appear in the configuration part of Claude Code in Action on Claude Academy.